**Agent view and `/goal` in Claude Code 2.1.139**

Agent view arrived in version 2.1.139 of Claude Code, Anthropic's agentic coding tool, as a Research Preview. It is a single list of every Claude Code session, whether that session is running, blocked on the user, or done. It is started from the terminal:

```bash
claude agents
```

The `/goal` command shipped in the same release. It sets a completion condition, and Claude keeps working across turns until the condition is met. `/goal` works in interactive mode, with `-p`, and in Remote Control, and an overlay panel shows live elapsed time, turns and tokens.